**Q: I expected every subagent result in the Python Agent SDK to list its models, but `modelsUsed` is usually not set. Is something broken?**

Nothing is broken. In the `Agent` tool's output, `modelsUsed` is set only when the model was swapped mid-run, so a subagent that stayed on one model has no list. The field exists on both the `"completed"` variant (finished tasks) and the `"async_launched"` variant (background tasks), and it requires Claude Code v2.1.212 or later. When set, it lists the models in the order they were used, with consecutive repeats collapsed into one entry. On `"async_launched"`, it covers the models used before backgrounding.

```python
models = result.get("modelsUsed")
if models:
    print("swapped mid-run:", models)
```